**What surrounds the controls list?**

*Curious newcomer here. Apart from the controls themselves, what else comes back when I call Security posture on the Compliance API, and can any of it be absent?*

The response has five top-level fields, counting `controls`:

- `type` is always `security_posture`.
- `organization_id` is the organization's UUID.
- `evaluated_at` is the RFC 3339 UTC time at which every control was evaluated.
- `comments_status` says whether attestation comments were read.
- `controls` is the array of the organization's controls.

None of them can be absent. Throughout the response, every field is always present, and one with no value is sent as `null`. Your code should therefore test values for `null` and can skip testing whether a key exists.